A technical project manager is writing a checklist for moving her team's Claude Code usage from the Anthropic Console to Microsoft Foundry. An engineer has added an item that reads "turn caching back on after the switch," and she wants to know whether it belongs there.

She can delete it. Prompt caching is enabled by default for Claude Code on Microsoft Foundry, just as it is on the Anthropic Console. The same default holds on Claude for Teams and Claude for Enterprise, Amazon Bedrock, Claude Platform on AWS, and Google Cloud's Agent Platform (formerly Vertex AI).

Her checklist is better spent on what does change in the move. Billing becomes pay-as-you-go through Azure, authentication becomes an API key or Microsoft Entra ID, and cost tracking moves from the Console's usage dashboard to Azure Cost Management.